**When my request includes earlier thinking blocks, what content is Claude's API actually matching them against?**

Each block is matched against everything that came before it. On a model with preserved thinking, such as Claude Opus 5.6 or Claude Haiku 5.5, every request that sends thinking blocks back gets a test called the prefix check. A block's prefix has three parts: the `system` prompt, the `tools`, and all the messages earlier than that block. The Claude API compares this content because the reasoning inside the block was about exactly that material. If the block was produced after your third message, its prefix covers `system`, `tools`, and the whole conversation up to and including that third message.